A university research programmer wants software that polices what her lab's agent can run and connect to. She prefers something open source and asks where she could get it and under what license.

NVIDIA OpenShell fits the description. It is open source secure runtime software from NVIDIA, designed to control what an AI agent can execute and reach while it works. As Anthropic describes it in a September 28, 2026 post, OpenShell governs and monitors all AI agent behavior and enforces policies for every action.

The software is released under the Apache 2.0 license. She can find it on GitHub and on NVIDIA's developer resources page. If the lab also uses Claude Managed Agents, Anthropic's APIs for deploying agents, Anthropic says the pair lets customers limit an agent, review its actions and confirm that the limits are in place.